**Side by side: success and failure results in Claude tool use (Python SDK)**

Code that runs a tool for Claude reports the outcome in a `tool_result` block. In the patterns below, `block` is the `tool_use` block (Claude's request for the tool) being answered, and `run_tool` is the developer's own dispatcher.

```python
try:
    result = run_tool(block.name, block.input)
    tool_results.append(
        {"type": "tool_result", "tool_use_id": block.id, "content": json.dumps(result)}
    )
except Exception as exc:
    tool_results.append(
        {"type": "tool_result", "tool_use_id": block.id, "content": str(exc), "is_error": True}
    )
```

| | Tool succeeded | Tool raised |
|---|---|---|
| `tool_use_id` | `block.id` | `block.id` |
| `content` | `json.dumps(result)` | `str(exc)` |
| `is_error` | absent | `True` |

The `try`/`except` keeps a hand-written agent loop alive: a malformed date or a rejected booking becomes a message to Claude instead of a crash. On receiving the flag and the error text, Claude has three courses open. It can retry with corrected input, ask the user for clarification, or explain the limitation. In Anthropic's calendar example, `claude-opus-5-6` is told "Too many attendees (max 10)" and the expected reply explains the cap, offering to split the meeting into two sessions or to let the user prioritize 10 people.

None of this wrapping is written by hand under the tool runner, the beta SDK abstraction started with `client.beta.messages.tool_runner()`. There a tool function just executes `raise ValueError("Too many attendees (max 10)")`. The runner wraps the error internally, and it also formats results and manages the conversation.